The `search-strategy` skill of the enterprise-search plugin (GitHub repository anthropics/knowledge-work-plugins) lays out its search flow in four stages. First, the user query is decomposed into per-source queries for ~~chat, ~~email, ~~cloud storage, Wiki and ~~project tracker, where names beginning with ~~ are placeholders for connected tools. Second, those queries are executed in parallel. Third, the results are merged, ranked and deduplicated. Fourth, a synthesized answer is produced.